**Where the error code is repeated in Claude API invite errors**

The error code of an organization invite error in Anthropic's Claude API appears a second time inside a nested object, whose type depends on the error. For `already_member` the type is `AlreadyMemberErrorDetails`, and for `cannot_invite_emails_with_unverified_domains` it is `CannotInviteEmailsWithUnverifiedDomainsErrorDetails`. The code `email_domain_not_allowed` pairs with `EmailDomainNotAllowedErrorDetails`, and `invite_already_exists` pairs with `InviteAlreadyExistsErrorDetails`. Each type holds an `error_code` field with the matching value, and the Invites resource calls this nested object `details`.